**Which provenance labels an application may set**

Beatriz is wiring a logistics dashboard to an agent through the TypeScript Agent SDK. Some prompts are typed by dispatchers, some come from her nightly job, and some come from her own orchestration code. Seeing seven values in the `SDKMessageOrigin` type, she plans to tag the orchestration messages as `coordinator`.

Only two kinds of `origin` are hers to set on a message she sends:

```typescript
{ kind: "human" } // what the user typed
{ kind: "task-notification", subkind: "scheduled-trigger" } // a scheduled run you declare
```

The first suits dispatcher input, and the second suits the nightly job; declaring a scheduled run requires TypeScript Agent SDK v0.3.280 or later. The other kinds should be left to Claude Code and Anthropic servers. If her application sets one of them, Claude reads the message as the user's by default, so the `coordinator` tag would not get her what she wants.